While debugging an email-triage agent, Lena wants one subscription to fetch updates by plain request and response so that she can watch each call, while her other subscriptions keep their automatic behavior. Reconfiguring the whole client would be overkill. The illustrative Python client SDK in SEP-3415, the MCP Events extension (created 2026-10-05, non-normative SDK guidance), lets a caller override delivery mode selection for a single subscription with the `delivery` argument:

```python
# Force poll
sub = await client.subscribe("email.received", arguments={...}, delivery="poll")

# Force push
sub = await client.subscribe("email.received", arguments={...}, delivery="push")

# Force webhook
sub = await client.subscribe("incident.created", arguments={...}, delivery="webhook")
```

Lena uses the first form. The other two carry conditions. Forcing `delivery="push"` produces an error when the server does not support push. Forcing `delivery="webhook"` produces an error when `WebhookConfig` is not set on the client or when the server does not support webhook delivery.